**Code review: parsing Get Activity Summaries in Python**

The change under review reads the JSON body returned by `GET /v1/organizations/analytics/summaries` in the Claude API, an endpoint for Claude Enterprise organizations that needs a `read:analytics` key. `body` is the parsed 200 response.

```python
for day in body["data"]:
    print(day["starting_at"], "Claude Tag, 30 days:",
          day["claude_tag_monthly_active_user_count"])
cursor = body["next_page"].strip()
```

**Comment 1: wrong label.** `claude_tag_monthly_active_user_count` is the number of Slack users active in Claude Tag over a 28-day rolling window. Its siblings are `claude_tag_weekly_active_user_count` for the 7-day rolling window and `claude_tag_daily_active_user_count` for the requested day.

**Comment 2: the key may not exist.** Deployments that do not offer Claude Tag reporting omit the Claude Tag fields altogether, so the bracket lookup raises `KeyError` there. The risk is wider than one product. Besides `starting_at`, `ending_at`, seat and invite counts, active-user counts and adoption rates, each object in `data` has per-product counts for Cowork, Chat and Cowork unified, chat, Claude Code, Claude Design, Claude Tag, Claude in Office and Claude Science, and every set except Cowork's is optional. A Claude Tag key that is present can also be null.

**Comment 3: `next_page` is null today.** The field is typed string or null and holds an opaque cursor when more results exist. Because the whole day series is currently returned at once, it is always null, and `.strip()` fails on `None`.

Suggested revision:

```python
key = "claude_tag_monthly_active_user_count"
for day in body["data"]:
    if key not in day:
        value = "not offered"
    elif day[key] is None:
        value = "no value"
    else:
        value = day[key]
    print(day["starting_at"], "Claude Tag, 28 days:", value)
cursor = body["next_page"]
```